Two tickets land on the desk of a developer at a plant-nursery software firm. One asks to rename the variable `SEED_KEY` to `SEED_SUPPLIER_KEY` in a grower's saved logins. The other asks how many suppliers a single grower can connect.

Both answers come from the constraints on vaults in Claude Managed Agents, a beta on the Claude API, Claude Platform on AWS, and Claude Models on Google Cloud (Anthropic managed). A vault is the collection of credentials associated with one end user, and it holds at most 20 credentials.

The rename can't be done as an edit. Each credential's key is immutable: `secret_name` for environment variable credentials and `mcp_server_url` for MCP credentials. The developer archives the `SEED_KEY` credential and creates a new one named `SEED_SUPPLIER_KEY`. He needs the secret at hand for that, because `secret_value` is write-only and never returned in API responses.